**`"omit"` for several upload targets in a Claude connector**

`credentials: "omit"` is the setting to use when an MCP server returns more than one upload target in a response to Claude. An upload target, in the experimental `io.modelcontextprotocol/files` extension, says where Claude sends one file, and `"omit"` means that the URL carries its own authorization. The alternative, `"include"`, reuses the tool call's `Authorization` header and comes with a deadline: Claude has to start each upload within five minutes of the server's response. Claude can send the files one after another, so later files have less of that window left.